Anthropic's system card for Claude Opus 4.8 lives on the company's main website, at https://www.anthropic.com/claude-opus-4-8-system-card. It records the safety evaluations for the model together with the deployment decisions made about it. The card is specific to Claude Opus 4.8, the legacy Opus model with the Claude API ID `claude-opus-4-8`, and its address is on www.anthropic.com rather than on platform.claude.com, where the Claude Platform documentation is hosted.